**Q: I put a password on some private files on my site this morning, so they should be gone from Claude's search results by now, correct?**

They may not be gone yet. Password protection was the right move: confidential or private content on a site needs it so that only authorized users can get access, and it also prevents that content from appearing in Claude outputs that rely on web search. It applies to all content types. The timing is where your assumption goes wrong. When content already appears in Claude's search results, adding a password removes it eventually, so don't count on it vanishing the moment you lock the files.